A payments company has services in six languages, all calling Claude Models on Google Cloud (Anthropic managed). A platform engineer is writing the tickets for a move to Claude Models on Google Cloud (Google managed) and needs to tell each team which piece of client setup to swap. In each Anthropic client SDK, the code that imports and creates the client changes as follows:

| Language | Anthropic managed | Google managed |
| --- | --- | --- |
| C# | `AnthropicGoogleCloudClient` | `AnthropicVertexClient` |
| Go | `googlecloud.NewClient()` | `vertex.WithGoogleAuth()` |
| Java | `GoogleCloudBackend` | `VertexBackend` |
| PHP | `Anthropic\GoogleCloud\Client` | `Anthropic\Vertex\Client` |
| Ruby | `Anthropic::GoogleCloudClient` | `Anthropic::VertexClient` |
| Rust | `google_cloud::Client` | `vertex::Client` |

Each team first installs the package that provides the new client; the C# team, for example, runs `dotnet add package Anthropic.Vertex`. Messages API calls stay as they are, apart from model IDs and features that the Google-managed offering doesn't support.